**`self_hosted` environments in Claude Managed Agents: who runs the container**

A `self_hosted` environment in Claude Managed Agents (beta) moves tool execution onto infrastructure you control, and the container's lifecycle, hardening and networking move with it. Run the container as a non-root user, give it a read-only root filesystem, and drop its capabilities. The sandbox's network egress is whatever your VPC or firewall allows. With a `cloud` environment, Anthropic handles lifecycle, hardening and networking instead. In the Python SDK the config holds only the type:

```python
client = anthropic.Anthropic()

environment = client.beta.environments.create(
    name="self-hosted", config={"type": "self_hosted"}
)
```